Aiko, a mobile developer, is writing her own workflow file from scratch so Claude can act on her app's GitHub repository. She has saved her credential in the repository's secrets, but the workflow still has to hand it to Claude somehow, and she can't remember what the field is called.

The Claude Code GitHub Action, which runs Claude Code in GitHub workflows, has a separate input for each kind of credential. The workflow passes the secret to the input that matches it. A Claude API key from the Claude Console goes to `anthropic_api_key`. An OAuth token tied to a Claude subscription goes to `claude_code_oauth_token`.

Aiko authenticates with her subscription, so her workflow contains this line:

```yaml
claude_code_oauth_token: ${{ secrets.CLAUDE_CODE_OAUTH_TOKEN }}
```

Had she stored an `ANTHROPIC_API_KEY` secret, she would pass it through the `anthropic_api_key` input.